**The card `Ask your admin to set up Claude on <host>` in Claude Desktop**

`Ask your admin to set up Claude on <host>` is an error card in Claude Desktop SSH remote sessions, and it appears on devices that have `sshHostProgramsPreinstalled` on. It reports that the host lacks Claude Code, lacks the SSH helper (also called the remote server), or `doesn’t have the version of Claude this app needs`. The administrator resolves it by installing the missing versions on the host and then checking that the SSH user can enter every parent folder of the installed files.